A chess-coaching site needs concrete numbers for the job that keeps each club's Claude credentials fresh, and its developer would rather not guess.

Anthropic's full refresh sample for Linked billing, part of Claude Platform OAuth (a Beta Service), sets them in Python like this:

```python
import httpx2  # comes with the Anthropic SDK

REFRESH_MARGIN_SECONDS = 600
REQUEST_TIMEOUT = httpx2.Timeout(10, connect=2)
SECOND_REQUEST_DEADLINE_SECONDS = 4
```

The sample refreshes when the access token has less than 10 minutes left, so the site must call the function for each club more often than every 10 minutes. It waits up to 2 seconds to reach `auth.claude.com` and 10 seconds for an answer.

A second request goes out only within 4 seconds of the first. That leaves time to arrive within the 30 seconds in which a replaced refresh token can be resent. It also falls inside the 10-second wait, so a request that timed out is never sent again.